On the first morning of a new project, an engineer at a logistics firm faces an empty repository. His team has decided that their shipment-tracking agent will run on Amazon's cloud, and he wants a starting structure for the project so that he does not have to lay out everything by hand.

The AWS Agents plugin, listed in the Claude plugin marketplace, addresses this first step. According to its listing, it provides skills for scaffolding agents, meaning setting up an agent's initial skeleton, with Amazon Bedrock AgentCore. The listing names two options for this work: Strands and LangGraph. He can therefore settle with his team on either Strands or LangGraph and use the plugin's scaffolding skills to begin the agent on AgentCore. The plugin is found at claude.com/marketplace/plugins/aws-agents.